The alts-brief skill in Anthropic's Claude for Financial Advisors plugin states the rule "Asking a platform's assistant is a read." A question put to a platform's own assistant counts as reading that platform, and this holds even where the platform keeps the question in the advisor's own history. The skill concludes that this is never a reason to leave the platform unread when gathering data for an alternative-investments brief.